A QA analyst receives a terminal command from a teammate that includes an OAuth client ID for a protected MCP server. She prefers working in the browser, so she wonders how to pass the same ID when launching the MCP Inspector's web interface.

She doesn't use a flag for it. The Inspector has three clients (web, CLI and TUI), and each defines its own flags. The five OAuth client flags are defined by the CLI and TUI only:

- `--client-config`
- `--client-id`
- `--client-secret`
- `--client-metadata-url`
- `--callback-url`

The web client gets the same settings through its Client Settings dialog, so she launches `mcp-inspector` normally and enters the values there. If she later moves to a terminal, she selects a client with `--cli` or `--tui` as the first argument, and the five flags become available.